**One shared vocabulary for the state of an MCP SDK issue**

An issue's status is described with the same words in every Model Context Protocol (MCP) SDK repository, because the SDK tier rules require exact label names everywhere. A maintainer chooses a single status for the issue, showing that its relevance is unclear, that it can't be reproduced yet, that work can begin, that it suits newcomers, or that people familiar with the codebase may contribute. Those five states are labeled, in order, `needs confirmation`, `needs repro`, `ready for work`, `good first issue` and `help wanted`.